**Long tool call or hung session? How do I tell in the TypeScript Agent SDK?**

Look for heartbeats. As long as a tool call is running in the main conversation, Claude Code sends a `tool_progress` message with `heartbeat: true` every 30 seconds. Each one includes `tool_name` and `elapsed_time_seconds`, which lets your app distinguish a slow call from a stalled session.

Three conditions apply. You need Agent SDK v0.3.214 or later to get the `heartbeat` field. Tool calls made inside a subagent produce no heartbeats, so silence from those calls is expected. Claude Code versions before v2.1.257 also sent no heartbeats for a foreground Agent tool call.